**Just called `agents.create()` for the first time in Claude Managed Agents. I saved the ID and threw the rest away. Did I miss anything? And is this the call where skills and MCP servers go?**

You missed one value. Keep `agent.version` along with `agent.id`. The ID is how later sessions find the agent, and the version is what a session supplies when it pins explicitly with `{type: "agent", id, version}`.

On your second question, yes. `POST /v1/agents`, the endpoint behind `agents.create()`, is where five fields of the agent's configuration live:

- `model`
- `system`
- `tools`
- `mcp_servers`
- `skills`

Make this call once, store both values, and reuse the agent across runs. Managed Agents is in beta, and the SDK exposes these calls under `client.beta.agents`.